**Cache diagnosis says "unavailable". Did my request fail?**

I toggled `tool_choice` between two calls to the beta Messages API and now `cache_miss_reason` has `type: "unavailable"`. Should I retry?

**Answer:** The request itself was processed normally, so this value does not signal a failure. `diagnostics.cache_miss_reason` is the field that explains why the prompt cache could not fully reuse the prefix of the request named by `diagnostics.previous_message_id`. The type `"unavailable"` (the `BetaCacheMissUnavailable` object) means the API can't give a diagnosis. One situation it covers matches yours: `model`, `system`, and `tools` are the same as in the previous request, but another parameter that affects the prompt differs. Both `thinking` and `tool_choice` are examples of such parameters, so compare those when you see this type.